**Should each update repeat the whole log so far?**

*I figured cumulative updates were safer, so every "running" result I send Claude for my migration job contains the full output since the start.*

Switch to sending only what is new. For async tools on the Claude Messages API, a progress update is a later `tool_result` with `status: "running"` for a call that hasn't finished. Its `content` should state that the work is still running and, apart from the job ID, hold only output that you haven't sent yet. If the previous update covered steps 1 and 2, the next one looks like this:

```json
{
  "type": "tool_result",
  "tool_use_id": "toolu_04",
  "content": "Job 8 is still running. Step 3 of 6 done: indexes rebuilt",
  "status": "running"
}
```

Your application has to track which output has already gone out.